# Code review: calling an undocumented endpoint from Go

**Change under review.** A service already uses the Anthropic Go SDK for the Claude API. The author needed an endpoint that has no typed method in the library and planned to write a separate request with a hand-built HTTP client.

**Comment 1: keep the SDK client.** The library is typed for the documented API, yet it can still reach other endpoints through `client.Get`, `client.Post` and methods for the other HTTP verbs. These requests respect the `RequestOptions` configured on the client, retries included, so nothing has to be rebuilt by hand.

```go
client := anthropic.NewClient(
	option.WithHeader("X-Some-Header", "custom_header_info"),
)

var (
	params map[string]any
	result *http.Response
)
err := client.Post(context.Background(), "/unspecified", params, &result)
if err != nil {
	panic(err.Error())
}
```

**Comment 2: why the header comes along.** The SDK follows the functional options pattern, in which each `option` function yields a `RequestOption`, a closure that modifies a `RequestConfig`. Options given to `anthropic.NewClient` cover all of that client's requests, so `X-Some-Header` accompanies this `Post` too. Options can also be attached to one call as trailing arguments, as in `client.Messages.New(ctx, params, opts...)`.

**Comment 3: the types are flexible.** The map and the `*http.Response` above are one pairing among several.

- `params` accepts an `io.Reader`, a `[]byte`, any object that `encoding/json` can serialize, or one of the library's "...Params" structs.
- `result` accepts a `[]byte`, an `*http.Response`, any object that `encoding/json` can deserialize, or a model defined in the library.

If the response shape is known, a small struct as `result` would read better than the raw response.

**Verdict.** Approve once the separate HTTP code is replaced with `client.Post`.